**Should I file an AWS quota increase to get more throughput for Claude Platform on AWS?**

No. Anthropic manages rate limits on Claude Platform on AWS directly, and AWS quota systems play no part in them.

To ask for more, sign in to the Claude Console with the Admin role, open `platform.claude.com/spending/rate-limits`, and click **Request higher limits**. That form is off limits to organizations that have HIPAA readiness enabled, a Zero Data Retention (ZDR) arrangement, or customer-managed encryption keys (CMEK) turned on.

The other route is open to every organization, including those: contact your Anthropic account representative or Anthropic support at support.claude.com.